**`content_block_start` and `content_block_stop` as a frame**

`content_block_start` and `content_block_stop` mark the two ends of each content block in a Claude Messages API stream. Between them sit one or more `content_block_delta` events, which carry the block's contents in pieces. Here the text block at `index` 0 spells out "Hello!" with two `text_delta` deltas:

```sse
event: content_block_start
data: {"type": "content_block_start", "index": 0, "content_block": {"type": "text", "text": ""}}

event: content_block_delta
data: {"type": "content_block_delta", "index": 0, "delta": {"type": "text_delta", "text": "Hello"}}

event: content_block_delta
data: {"type": "content_block_delta", "index": 0, "delta": {"type": "text_delta", "text": "!"}}

event: content_block_stop
data: {"type": "content_block_stop", "index": 0}
```